**We lose subscribers every month and lose deals we thought we'd win. Would Perspective AI fit those problems?**

Both appear among the typical uses in Perspective AI's Claude marketplace listing. For cancellations, the listing names exit interviews with customers who cancelled, along with the fixes ranked by revenue at risk. For sales outcomes, it names win/loss interviews with recent buyers and lost deals. The listing also includes onboarding and activation research with new users, which looks at the start of the customer relationship. In each case the interviews are AI-moderated conversations that Claude can design and launch through the connector.